**Choosing a pointer action in the browser toolset of Anthropic's beta Messages API**

The beta Messages API (`/v1/messages`) defines several pointer actions under `toolset_name: "browser"`. Most can act at a viewport coordinate or on an element reference, a choice that the type `BetaBrowserClickTarget` expresses. The gesture you need determines the action.

**A single click with the left or right button.** Use `left_click` or `right_click`. Each has a `target` of type `BetaBrowserClickTarget`, an optional `tab_id` and an optional `modifiers` string.

**A click with keys held down.** Put the chord in `modifiers` on `left_click` or `right_click`, for example "shift", "ctrl+shift" or "cmd+alt". The chord is held for as long as the action lasts.

**A middle-button click.** Use `middle_click`, at a coordinate or on a referenced element.

**Two or three left clicks.** Use `double_click` for a double left-click and `triple_click` for a triple left-click. A triple click typically selects a line or paragraph. Either action can be aimed by coordinate or by reference.

**Cursor movement with no click.** Use `hover`, whose `target` is also a `BetaBrowserClickTarget`, so it can move to a coordinate or to an element.

**A drag between two points.** Use `left_click_drag`, which presses at `from`, drags to `target` and releases. Here the choice of target type disappears, because both ends must be coordinate targets:

```json
{
  "type": "tool_use",
  "id": "call_6",
  "name": "left_click_drag",
  "toolset_name": "browser",
  "input": {
    "from": { "type": "coordinate", "x": 100, "y": 300 },
    "target": { "type": "coordinate", "x": 420, "y": 300 }
  }
}
```